**Walkthrough: what happens during a build on Lovable**

Suppose that someone with no coding background wants a booking app for a small yoga studio. This hypothetical build follows the way Anthropic's customer case study describes Lovable, an EMEA-based software startup that uses the Claude Platform.

1. **Describe.** The owner writes what the app should do in plain language. Lovable's product is built to turn such a description into production-grade software.
2. **Plan.** In chat-based planning, the owner works through what to build and how to structure it before any code is written. Lovable's first version lacked this step and simply carried out the instructions it was given.
3. **Delegate.** Under the surface, a main agent reasons about the build. It hands smaller pieces of work to subagents, which are secondary agents that take on parts of the job, and it matches each task to the model best suited to it. Product lead Alexandre Pesant describes the design as a harness around a main agent that uses subagents to orchestrate tasks.
4. **Refine.** Lovable tells the owner that it is done and asks what to change. The conversation goes back and forth until the app matches what the owner had in mind.

The planning step helps explain how CEO Anton Osika talks about the product. He said the company came to see Lovable "more as a co-founder than an AI software engineer." He also says, "We're not in the business of code generation," and defines the business as "unlocking new economies and empowering every human out there who wants to create something" by making something super complex seem very simple.